**Q: Who do I email to get a PDF of my Claude Academy badge? I'd also like it on LinkedIn.**

Nobody; support has no part in this. Every completion badge you've earned is already listed on the Your learning page at academy.claude.com.

Open the badge there and pick the option you need:

- **Download PDF** saves a copy of the badge.
- **Add to LinkedIn** puts it on your LinkedIn profile.

The badge also has a public verification link, which you can share in any other place where you want people to be able to check it.